**What does the incoming URL look like after someone clicks Continue with Claude while adding my connector?**

Claude directs the browser to your connector's authorization endpoint and adds the parameter `idp_hint=claude`:

```text
https://auth.example.com/authorize?response_type=code&client_id=CLAUDE_CLIENT_ID&...&idp_hint=claude
```

Read `client_id` carefully, because two client IDs are involved. `CLAUDE_CLIENT_ID` stands for the ID that your own server uses for Claude, which is the OAuth client asking for access to the person's account with you. It is not the client ID of the OAuth app that you set up in the Claude Console. Signing in with Claude is in beta, and its parameters can change during that period.